**Parent organization keys and project tag reports**

In the Usage and Cost Analytics API on Claude Platform, a parent organization's key reports across that parent's child organizations. It cannot break those reports down by project tag. A request made with the parent key that groups by a project tag, or filters by one, returns a `400` error. The cause is that each organization has its own tags. Both of these forms fail with a parent key:

```
group_by[]=tags.claude_project[cost_code]
tags[claude_project][cost_code][]=CC-4410
```

Send such requests with each child organization's Analytics API key. Reporting by project tag is in beta, with the beta header `analytics-usage-cost-2026-08-24`.